**For budgeting: is the S3 bucket a temporary cost if we leave EFS later?**

*We run on Claude Platform on AWS and are about to attach customer-owned storage to our first workspace.*

Budget for keeping it. On Claude Platform on AWS, a storage destination for Enterprise Frontier Safeguards (EFS, beta) can't be deleted once a workspace has used it. After you take the Amazon S3 bucket off your workspaces, it therefore keeps showing as **Draining**, the status for a bucket that a workspace used earlier and none uses now.

Plan to retain both the bucket and Anthropic's access to it. While it's **Draining**, its versioning, lifecycle rules, KMS key, and IAM roles also stay in place. Talk to your Anthropic account team before removing Anthropic's access.